The `breakdown-diagnosis` skill in Claude for Manufacturing does more than rank the likely causes of a machine failure. It drafts the change to the PM (preventive maintenance) interval that would stop the failure from recurring, and it emits a downtime record for the next production report. The skill also has a batch mode, which looks beyond one machine and ranks bad actors across every asset.